Requests to Claude Managed Agents need a beta header, yet Rust application code never supplies one. Anthropic's Rust SDK, the `anthropic` crate, adds it inside the Managed Agents methods. What the developer does have to remember is the path to those methods: agents, environments and vaults are all reached by first calling `.beta()` on the SDK client and then naming the resource.

```rust
// params is an AgentCreateParams value; the method adds the beta header
let agent_id = client.beta().agents().create(params).await?.id;
```